**Is there an Anthropic course for people who reach Claude through AWS? I'd like a structured path rather than scattered tutorials.**

Yes. Claude Academy offers a course titled "Claude with Amazon Bedrock". It opens with a course introduction and an overview of Claude models. From there it moves through eight subject areas: working with the API, prompt evaluations, prompt engineering, tool use, Retrieval Augmented Generation (RAG), features of Claude, the Model Context Protocol (MCP) and agents. The order runs from API basics, such as making a request, up to agent topics, such as Claude Code and Computer Use, so you can follow it from start to finish as a single path.